**Q: How much time did TRY actually save on everyday work after bringing in Claude?**

Anthropic's case study reports that TRY, Norway's largest communications group, cut the time spent on routine tasks by 30% with Claude Enterprise. The figure applies specifically to routine tasks. According to the case study, the freed time let TRY's teams focus on higher-value creative and strategic work for customers. The 30% reduction is one of the two headline results in Anthropic's write-up of TRY, where it appears as "30% time savings" next to a separate figure for proposal speed.